**Q: Three things keep coming up in our ZDR setup on Claude Platform: a legacy arrangement, platform terms and customer approvals. What does each one actually do?**

A: Each has its own job when your end customers (the companies you serve) apply to Anthropic for zero data retention (ZDR). Your Legacy ZDR arrangement is what provides ZDR in the first place. The Platform Zero Data Retention terms extend that ZDR to the Covered Models those terms cover. Anthropic's approval of an application then determines which end customers can use ZDR on those models. So the arrangement supplies ZDR, the terms bring in the models, and the approvals decide the customers.